Until this week, a ferry operator's announcement writer called Claude from C# with a long-held key. Now the service gets an access token from Workload Identity Federation, and the developer is about to paste it into the slot where the key used to go.

The Anthropic C# SDK keeps a separate property for each kind of credential that you pass yourself. `ApiKey` is for a Developer API key. `AuthToken` is for an access token, such as one that federation issues. The ferry service's token belongs in the second:

```csharp
using Anthropic;

AnthropicClient client = new() { AuthToken = accessToken };
```

Here `accessToken` is the service's own variable holding the token. The matching environment variables are `ANTHROPIC_API_KEY` and `ANTHROPIC_AUTH_TOKEN`. If the old key is still present in the environment, more than one credential source exists, and the SDK's credential precedence determines which one wins.